A dream is one run of Dreaming, the Claude Managed Agents batch job that distills memories from past sessions. Its `inputs` are what it reads from, for example an existing memory store plus historical and recent sessions. Its `instructions` value is an optional steering prompt that shapes how the dream organizes what it extracts. According to the "Agents that remember" workshop, a dream runs asynchronously, and its output is a new memory store. The workshop passes its steering prompt to the `ant` CLI like this:

```bash
--instructions "I am attending CwC, and I want to remember what I've learned."
```